**Q: I thought Claude in PowerPoint was only a generator, meaning it makes slides once and any changes afterward are on me. Is that right?**

It does more than generate. Claude for PowerPoint, the product also known as Claude in PowerPoint, can edit slide content in addition to producing new slides. It is meant for both building and editing presentations, and you do either one without leaving the PowerPoint app. Suppose Claude has created a deck from your prompt and the content of one slide isn't what you wanted. You can use Claude to edit that content instead of making the change entirely by hand. Editing slide content counts among the product's basics, alongside creating a new deck from a prompt.